You moved to the newest release of Anthropic's Python client for a feature it adds, yet your Claude API code behaves as if nothing changed. The most likely explanation is a mismatch between the version you installed and the version your program loads: an older copy of the `anthropic` package is still in use by the Python environment. To settle it, compare the release you meant to run with the value that the Anthropic Python SDK exposes as `anthropic.__version__`:

```python
import anthropic

print(anthropic.__version__)
```